The offline stand-in in the support-desk example of anthropics/single-agent-loop-kit could not reach the new `diagnostics` tool. Its router rules only know `delegate`, so with `as-tool-diagnostics.diff` applied, an offline run still sends the device tasks down the old route. Offline coverage of the new path came only from the five unit tests in the diff. The path first met a model in the paid run of 2026-10-09, which used `KIT_MODEL=claude-opus-5`.